An astronomy app asks Claude whether tonight suits stargazing. Claude reasons, calls a cloud-cover tool, receives the forecast, and then answers in plain text with no further reasoning. The developer hoped Claude would weigh the forecast before replying and suspects a bug.

Nothing is broken. On the Claude API, the behavior depends on interleaved thinking, which lets Claude think between tool calls, including after it receives tool results. When interleaved thinking is not enabled, Claude responds to a `tool_result` with text only and does no additional thinking until the next `user` message arrives. To get reasoning about the forecast, the app needs interleaved thinking in effect. It is automatic when a request uses adaptive thinking, in which Claude sets its own thinking allocation. With manual extended thinking, support depends on the model.